**Plan and billing checks before resolving a spend request**

Approving or denying a member's request for a higher spend limit works only when the organization meets two conditions. Without an Enterprise plan, the call returns 400 with "this endpoint is not supported for this organization type". With usage credits switched off, it returns 400 with "overage billing is not enabled for this organization". Both checks run on the `/approve` and `/deny` actions under `/v1/organizations/spend_limit_increase_requests` in the public beta Claude Enterprise Admin API.